Where is a given Claude Tag Bundle attached? In Terraform, `anthropic_beta_claude_tag_bundle_targets` answers that by reading the Bundle's targets. Three other data sources also read several items: `anthropic_beta_claude_tag_bundles` for the organization's Bundles, `anthropic_beta_claude_tag_slack_workspaces` for workspaces that are set up, and `anthropic_beta_claude_tag_slack_channels` for the channels set up in a workspace. For a single item, use `anthropic_beta_claude_tag_bundle_target`, `anthropic_beta_claude_tag_bundle`, `anthropic_beta_claude_tag_slack_workspace` or `anthropic_beta_claude_tag_slack_channel`. All eight use the beta Claude Tag API, which only Claude Enterprise organizations can access.